**Reading what a single MCP server printed to stderr**

To see the messages that one specific MCP (Model Context Protocol) server wrote to standard error while running under Claude for Desktop, open the log file named after that server. The naming pattern is `mcp-server-SERVERNAME.log`, in `~/Library/Logs/Claude` for macOS or `~/.config/Claude/logs/` for Linux. Lines in it do not always signal a problem. Servers that communicate over stdio may route every log message through stderr, which means informational output can appear there alongside real errors.